Next quarter, an airline catering supplier will choose its cloud vendor, but its developer has to start now on a tool that renders menu cards in Arabic, Japanese and French. The tool must not be tied to a platform that may lose out.

The Messages API keeps the choice open. It is the one API through which Claude's multilingual support is listed on every supported platform: the Claude API, Claude Platform on AWS, Amazon Bedrock, Amazon Bedrock (bedrock-runtime), Microsoft Foundry, and both the Anthropic managed and Google managed versions of Claude Models on Google Cloud. All models are covered on each.

Managed Agents has narrower reach. It is listed for multilingual support only on the Claude API, Claude Platform on AWS and Claude Models on Google Cloud (Anthropic managed), so building on it limits the supplier to those three.